**`src/core/error.ts`**

`src/core/error.ts` is the file in the Anthropic SDK for TypeScript (`@anthropic-ai/sdk`) that contains the error class for each HTTP status. Classes for error codes live elsewhere. Where the API spec declares error codes, the class for a code extends its status class, and it is placed in the resource file that has the details type for that code.